**Breaks that contributors must report by hand**

Changed defaults and newly rejected inputs all slip past the automated compatibility check, and so do most breaks in hand-written API. Contributors to the Anthropic SDK for Rust therefore have to call them out on their own. What the check does cover is the generated tests, taken from the `breaking-change-baseline` tag if one exists, or else from `main`, and checked against the branch; lacking both a tag and `main`, it skips. The anthropic-sdk-rust CLAUDE.md gives this account of `detect-breaking-changes`, for repositories where CI runs that job.